The test call to a print shop's job-queue MCP server left no success line, and the developer has been tailing only one container while guessing at causes.

To find where a request failed in a Claude Enterprise MCP tunnel, read the last 15 minutes of two logs: the tunnel client's, for the connection to Anthropic, and the proxy's, for the TLS handshake and the routing to the server.

On Helm:

```bash
kubectl -n mcp-tunnel logs -l app.kubernetes.io/component=gateway -c tunnel-client --prefix --tail=-1 --since=15m
kubectl -n mcp-tunnel logs -l app.kubernetes.io/component=gateway -c mcp-proxy --prefix --tail=-1 --since=15m
```

On Docker Compose, in the deployment directory:

```bash
docker compose logs --since 15m tunnel-client
docker compose logs --since 15m mcp-proxy
```

Replace `mcp-tunnel` if the install has another name. A research preview tunnel must be on release 3.0.0 or later for these commands to apply.